Claude Models on Google Cloud (Google managed) makes mid-conversation system messages available in the Messages API. These are `role: "system"` entries appended to `messages` to introduce an instruction partway through a conversation. The supported models are Claude Fable 5.2, Claude Mythos 5.2, Claude Fable 5.1, Claude Mythos 5.1, Claude Fable 5, Claude Mythos 5, Claude Opus 5.6, Claude Opus 5.5, Claude Opus 5, Claude Opus 4.8, Claude Sonnet 5.6, Claude Sonnet 5.5 and Claude Haiku 5.5.